**Code review: classifying 429 responses from the Claude API (Python)**

The submitted helper takes a parsed JSON error body:

```python
def classify(body):
    if body["error"]["type"] == "rate_limit_error":
        return "rate_limit"
    return "other"
```

**Comment 1: ramp limits are mislabeled.** A ramp limit caps how fast token usage on a model can grow, and its 429 also has type `rate_limit_error`. On the Messages API, `error.details.error_code` separates the two:

```python
def classify(body):
    error = body["error"]
    details = error.get("details") or {}
    if details.get("error_code") == "ramp_limit_exceeded":
        return "ramp_limit"
    if error["type"] == "rate_limit_error":
        return "rate_limit"
    return "other"
```

**Comment 2: count the right tokens when pacing.** Whatever handles `"ramp_limit"` should add `input_tokens` and `cache_creation_input_tokens` and leave out `cache_read_input_tokens`. Uncached input and cache writes count toward a ramp limit, and cache reads don't.

**Comment 3: record which API was called.** The label `"rate_limit"` doesn't say which pool ran out. Claude Managed Agents has per-organization limits apart from the Messages API: 300 requests per minute for create endpoints (agents, sessions, environments) and 1,200 for read endpoints (retrieve, list, stream). The Files API has another separate per-organization limit, common to upload, list, retrieve, download, and delete.

**Comment 4: group fast mode models correctly.** For `speed: "fast"` calls, Claude Opus 5.6 and Claude Opus 5.5 use one shared fast mode rate limit on platforms where both offer fast mode, so track them together. Don't treat a missing access request as an error, either: some models have a default fast mode rate limit on qualifying usage tiers. For Claude Opus 5, fast mode is in research preview.